A 400 error that appears after switching an application to Claude 4.7 or a later model can come from a leftover thinking setting. Code written for earlier generations may still configure extended thinking, while Claude 4.6 and later models should be moved to adaptive thinking with depth set through effort. The setting to look for in the Claude API request is `budget_tokens`, which every model from Claude 4.7 onward rejects with that status code.